Nine separate contracts reduced to one last year, at a cost 14% lower, for a named customer called Corwin & Bay: that is the sample of a well-grounded claim for an outreach email. Set against it is a line boasting of having helped dozens of property managers reduce HVAC spend "by up to 30%", a figure with no origin at all. The contrast between one specific customer's result and an unsupported percentage is how the gotchas file for the outreach-composer skill in Anthropic's small-business plugin illustrates the mistake it labels "an invented result."